With Motley AI, a plugin in the Claude marketplace, users can put five kinds of question to their business data: KPIs (key performance indicators), trends, comparisons, rankings and breakdowns. The answers are computed from the users' governed definitions, which are the shared metric definitions, dimensions and table relationships that Motley keeps in a semantic layer over the connected database.